Disappointing numbers from an eval of a Claude API application may be the eval's fault. Look first at any case that no variant ever passes, since a defect in the case explains that pattern more often than real difficulty does. Then consider whether accuracy is stuck under a ceiling because some expected answers are simply incorrect, something that routinely affects even popular benchmarks to a meaningful degree. The two suspects are the broken case and label error.